On an interactive fiction platform, a noticeable share of players' requests get declined by the model. The developer drops these from her cost estimate, reasoning that a response with no story in it costs nothing.

The Claude API marks such a response with `stop_reason: "refusal"`, and some refusals are billed. When a meaningful share of responses end this way, the cost profile should size them as a line item of their own. Token counts alone do not show this cost, so a total of input and output tokens won't separate it out.

She counts the responses whose `stop_reason` is `"refusal"` and works out their share of traffic. Because only some are billed, she checks Anthropic's current documentation for which ones, then lists the amount separately. API spend is optimized per completed task, and a billed refusal adds cost without delivering the story.